You may want Anthropic to know more about a customer than the bare minimum when you create that customer's Claude Platform user profile: whether it is an individual, its country, when it was onboarded, its account status. Such facts are optional, and a request can include them like this:

```json
{
  "external_user_details": {
    "entity_type": "individual",
    "country": "ES",
    "reference_id": "user-4821",
    "onboarded_at": "2026-03-15T10:00:00Z",
    "account_status": "active",
    "email_hash": "8fac453d04351152e705c17d1ce2a0f079400e2a0edf662e97d803427fd608c9"
  },
  "metadata": {
    "plan": "pro"
  }
}
```

The JSON goes to `POST /v1/user_profiles`, with the customer facts under `external_user_details` and the plan under `metadata`.